If per-user extension attributes written for the Claude Office add-in have no effect and no error appears, the cause may be that the add-in is not getting an Entra token. The attributes reach the add-in only as claims in that token, so without one they are never read. The add-in does not acquire the token unless its manifest includes `entra_sso=1`, which makes that setting a prerequisite for per-user attributes.